Customers of a custom T-shirt printer type their own slogans, and Claude checks each one. The developer's prompt demands a written reason every time, so harmless slogans like "Best Grandpa" come back with text that nobody needs.

Anthropic's example moderation prompts make the `"explanation"` field optional and attach a condition to it. The yes-or-no prompt in `moderate_message` says:

```
"explanation": [Optional. Only include if there is a violation.]
```

The graded prompt in `assess_risk_level`, which scores from 0 (no risk) to 3 (high risk), says:

```
"explanation": <Optional. Only include if risk level is greater than 0>
```

Either line reserves the reason for slogans that have a problem. Dropping `explanation` from the response format altogether cuts output tokens even further. The shop should weigh that saving, because this field is what the examples use to tell users why their text was flagged.